A podcast producer has an interview saved as a file on his laptop and wants Claude to work with it, but he is unsure where to begin. Getting started with the VideoDB connector for Claude follows a set order. First he connects his VideoDB account. After that, he can either share a public video link or ask Claude, "What's in my VideoDB library?" to see what is already stored there. His laptop file is the case that needs an extra step: files on a user's computer have to be uploaded at console.videodb.io first. So he uploads the interview at console.videodb.io, connects his account, and then asks about his library to find it.